A verified teacher who signed up individually and goes looking for a way to invite members, buy seats, or set spend controls won't find one. Also absent are billing, member management, roles and permissions, usage credits, premium seats, domain capture, and SSO (single sign-on). These are Team plan features that have been switched off for individual Claude for Teachers accounts, even though such an account runs on a free Claude for Teams plan.